A data pipeline at a publishing house exports members' saved Claude instructions to a warehouse. The first request succeeds, but the second returns 400 Bad Request. The code builds the first URL with all its filters, then builds later URLs from the continuation token alone.

The Compliance API's user preferences endpoint, `GET /v1/compliance/organizations/{org_uuid}/user_preferences`, rejects that pattern. Every page request must carry the same `include_unset` value (which controls whether all current members are listed) and the same `user_ids[]` values (which narrow the list to specific members). Otherwise the call returns 400.

The repair is to keep those parameters fixed for the whole run and add `page`, set to the previous response's `next_page` token, unchanged. Page size comes from `limit`, which defaults to 20 and can go up to 100. This endpoint is in beta and available only for Claude Enterprise organizations.